The `compaction_` prefix marks `error.details.error_code` values from Claude API on-demand compaction (beta `compact-2026-09-04`):

- `compaction_unavailable` (529 `overloaded_error`) is a transient server problem while producing or reading a summary block, so retry.
- `compaction_block_misplaced` (400) requires removing summarized messages in front of the block.
- `compaction_signature_invalid` or `compaction_content_mismatch` (400) requires sending the block exactly as returned.
- `compaction_nothing_to_summarize` (400) requires at least one `user` or `assistant` message.

Only some 400 errors have a code. Parameter errors, such as a field that can't be combined with `compaction`, carry just a message.